**Worked example: an orchestrator, three subagents and MCP handles**

An agent orchestrator plans an office party through an authenticated shopping server that speaks the Model Context Protocol (MCP). The server follows SEP-2567 (created 2026-03-11), which replaces sessions with explicit handles, meaning IDs that tools return and the model passes along. Two subagents should fill a shared food basket, and a third should keep decorations apart.

```text
orchestrator:  create_basket()  -> bsk_a1b2c3   (food)
subagent 1:    add_item("bsk_a1b2c3", ...)
subagent 2:    add_item("bsk_a1b2c3", ...)
subagent 3:    create_basket()  -> a second basket_id (decorations)
```

**Scopes.** A session offers exactly one scope per connection. Here the model creates two scopes and decides for each whether it is shared or isolated. Had it wanted session-like behavior, one ID created at the start of the conversation would have been enough. The reverse substitution is not generally available.

**Tool discovery.** While sessions were possible, a client could not tell in advance whether a server mutated `tools/list` per session, so it fetched the list again per session per server. That is the `O(subagents × servers)` cost, and SEP-2567 argues that opt-in sessions would have kept it, since the mere possibility forces the re-fetch.

**Carrying the ID.** SEP-2567 contends that the models of its time reliably handled opaque strings like file paths, URLs, commit hashes, PR numbers and UUIDs. Compaction of a long conversation is harder, yet a compactor that discards live tool-call results would equally erase the model's knowledge of a session-scoped cart's contents.

**Access.** The value `bsk_a1b2c3` now sits in the chat log. So that it does not become an unauthenticated capability, the server treats it as a name and checks `(id, auth_context)` on each call, much as an ACL, and not ID secrecy, protects a Google Doc.